**@-mentions no longer toggle MCP servers in Claude Code**

Enabling or disabling an MCP server through an @-mention stopped working in Claude Code 2.1.6, because that release removed the ability. The Claude Code changelog entry announcing the removal gave a slash command as the replacement, with a `<name>` placeholder for the server. That command is `/mcp enable <name>`.